Workspace keys are a legacy form of Developer API key for the Claude API. A workspace key acts as no one, is usable only in the workspace where it was created, and stops working when that workspace is archived. For new integrations, use a personal key or a service account key. Those two types are tied to an identity, which means they don't outlive the person or service account that owns them.